**We call Claude from a couple dozen places in our Rust codebase, and I'd love to print the status of every response without touching each call site. Is there a hook for that?**

Middleware does this. In the Anthropic Rust SDK, which is in beta, middleware is your own code that runs around each request. Build it with `middleware::from_fn()`, passing an async closure that receives the `request` and a `next` value. Calling `next.run(request)` passes the request on and yields the response, which you can inspect before returning it.

```rust
let log = middleware::from_fn(async |request, next| {
    let response = next.run(request).await?;
    println!("{}", response.status());
    Ok(response)
});
let client = ClientBuilder::from_env().middleware(log).build()?;
```

Registering it with `middleware()` on the client builder attaches it to that client, so the call sites stay unchanged.